The `CLAUDE.md` file in `managed-agents/copilot-kit-ag-ui`, part of the anthropics/claude-quickstarts repository, is the project file that Claude Code reads for the finance assistant demo built on Claude Managed Agents and CopilotKit. Among other things, it sets the manner of a guided setup. When a user asks to be walked through setting up the demo, Claude Code is told to proceed step by step, to run the commands on the user's behalf where it can, and to check each result before it moves to the next step.